**Viewing, changing or starting a cloud scheduled task from the terminal**

You can look after Claude Code cloud scheduled tasks (formerly routines, in research preview) without opening claude.ai/code/routines in a browser. To start a task right away instead of waiting for a trigger, type this in the Claude Code CLI:

```
/schedule run
```

When a task needs a change, the command is `/schedule update`. If you first want to see which tasks exist on your account, use `/schedule list`. These commands act on the cloud tasks, which keep working while your laptop is closed.